A data analyst's Claude Code plugin lets each project name the file that it should load, and she worries that an entry could point up and out of the intended folder. That trick is path traversal, done with `..` in a path. If plugin settings contain file paths, the plugin-settings skill in the plugin-dev plugin says to check for it. The example reads `data_file` from `$FRONTMATTER`, the YAML block of the `.claude/plugin-name.local.md` file, and rejects any value with `..` anywhere in it:

```bash
FILE_PATH=$(echo "$FRONTMATTER" | grep '^data_file:' | sed 's/data_file: *//')

# Check for path traversal
if [[ "$FILE_PATH" == *".."* ]]; then
  echo "⚠️  Invalid path in settings (path traversal)" >&2
  exit 2
fi
```

On a match, the invalid-path warning goes to stderr and the script stops with `exit 2`.